**The 1,024-token minimum for a thinking budget**

The smallest thinking budget a developer can set by hand in the Claude beta Messages API is 1,024 tokens. That number is the floor for `budget_tokens`, the value used in manual extended thinking, which is selected with `{"type": "enabled"}`. Tokens spent on thinking are counted against `max_tokens`. To hand Claude the decision about when and how much to think, a request uses adaptive thinking instead, on a model that accepts that type:

```json
"thinking": {"type": "adaptive"}
```